**Clone still fails after disabling certificate checks**

Suppose a Claude Code self-hosted runner (v2.1.283 or later, in the public beta for Team and Enterprise plans) uses Anthropic-managed git behind a proxy that re-signs TLS traffic with a private certificate authority (CA). Trying to skip verification won't get the runner's clone to succeed, since that clone verifies certificates regardless. The fix is to establish trust: install the CA in the host's system certificate store, or set `GIT_SSL_CAINFO` to a PEM file of your CAs. The variable that has no effect on this clone is `GIT_SSL_NO_VERIFY`.